# Code review: a member export for Claude Enterprise in Python

The submitted script uses the Python SDK to print the members of a Claude Enterprise organization through the Admin API:

```python
client = anthropic.Anthropic()

users = client.organization.users.list(limit=20)

for user in users:
    print(f"{user.id}: {user.email} ({user.role})")
```

**Authentication is fine as written.** The author asked whether headers are missing. The Admin API expects `anthropic-version` on every request, but the SDK adds it, along with the key. What the deployment needs is `ANTHROPIC_API_KEY` set to an Admin API key. The `ant` CLI sends both in the same way.

**The change description is wrong about the count.** It says the script prints "the 20 newest members". The order is right, since members arrive newest first. The count is not: iterating makes the SDK request more pages, so 20 is the page size. The author may have been thinking of the CLI, where `--limit` is the total for member and invite lists, though a page size for group and role lists.

**Consider a bigger page.** For a full export, `limit` can be raised from its default of 20 to as much as 1,000. If this is ever rewritten with raw HTTP, it must page by ID: pass at most one of `before_id` or `after_id`, take the values from `first_id` and `last_id`, and repeat until `has_more` is `false`.

**More fields are available.** Besides `id`, `email` and `role`, each object in the `data` array has `name`, `added_at` and a `type` of `"user"`.